`server.id_marker` decides what comes after the prefix in every ID that a self-hosted Claude Managed Agents server creates. Its environment variable is `CMA_SERVER__ID_MARKER`, and it defaults to `local`, which produces IDs shaped like `sesn_local_01…`. The value `none` leaves the marker out and produces `sesn_01…`, the form that the hosted service uses.

```yaml
server:
  id_marker: none
```